**Order of work for extending an MCP tunnel to another cluster**

Network access comes first when a new cluster joins an existing Claude Enterprise MCP tunnel: its IP allowlist entry and outbound connections are among the Helm prerequisites. Replica counts come second, chosen so that all installs total at most three tunnel clients. The last stage is deployment. Create a fresh directory and go through the entire Helm setup with the count you picked, watching for the steps that are marked as different for another install of an existing tunnel.